**Two routes to the same refusal**

A build engineer, Kwame, tries to restore files that an agent changed during an overnight job. From a shell script he runs `claude -p` with `--rewind-files` and gets "File rewinding is not enabled". A colleague resumes the session from a Python Claude Agent SDK script and sees the same message.

Both attempted a non-interactive rewind without file checkpointing enabled. File checkpointing backs up files before the Write, Edit, or NotebookEdit tools change them, so they can be restored. The error arises in two situations: running bare `claude -p` with `--rewind-files`, and running an SDK session, a resumed one included, whose options don't enable checkpointing.

Kwame fixes the Claude Code command by setting `CLAUDE_CODE_ENABLE_SDK_FILE_CHECKPOINTING=true` when running it. His colleague adds `enable_file_checkpointing=True` to the resumed session's options; in TypeScript the option is `enableFileCheckpointing: true`.